Twelve hours is the longest that an identity-federated session with Claude in Amazon Bedrock can run. Such a session starts with a login at the corporate identity provider. The developer then takes on a role in IAM and signs requests to `bedrock-mantle` using temporary credentials from AWS STS. This authentication path is known as IAM assumed roles.